A `claude-fable-5-2-fast` deployment is how Claude in Microsoft Foundry serves Claude Fable 5.2 in fast mode. Fast mode has a model ID of its own on this platform, so requests go to that deployment and do not include the `speed` parameter. The support covers deployments hosted on Anthropic. This differs from the Claude API, where Messages API requests choose fast mode for Claude Fable 5.2 with `speed: "fast"`.